An engineering manager, Tomás, is reviewing which add-ons his team may install. A developer has asked for something that lets Claude work in a browser, and Tomás wants to know how much ground it covers before he approves one tool for clicking through pages and another for speed checks.

Chrome DevTools MCP, a plugin in the Claude marketplace, provides 29 tools. They span four areas: browser automation, performance profiling, network analysis and debugging. Browser automation includes clicking, typing and filling forms. Performance profiling includes traces and memory snapshots. Inspecting network requests, reading console messages and capturing screenshots belong to the same toolset. Both of the needs that Tomás had in mind fall within those 29 tools, so a single plugin covers them.